**Q: Can I hide certain Claude connectors from certain people? We want sales to see Salesforce but not GitHub.**

Yes, if your organization is on a Claude Enterprise plan. Connectors are the integrations that give Claude access to tools such as Salesforce, GitHub, Slack or Google Drive, and what a person sees depends on their type of role. Someone on a custom role sees only the connectors their roles include. Someone on a built-in role sees every connector that has been enabled org-wide. For your case, put the sales team on a custom role that includes Salesforce and leaves GitHub out; if they stay on a built-in role, GitHub will appear for them once it is enabled for the organization.